Developers who want a working MCP App, an interactive chat interface served by a Model Context Protocol (MCP) server, can start from an example that matches their goal. A CesiumJS globe is in `map-server`, Three.js scenes are in `threejs-server`, and shader effects are in `shadertoy-server`. Data exploration is covered by `wiki-explorer-server`, `cohort-heatmap-server` and `customer-segmentation-server`, while `budget-allocator-server` and `scenario-modeler-server` represent business applications. All eight are ready to run and live in the examples directory of the GitHub repository modelcontextprotocol/ext-apps.